# How to get scheduled work going again after resuming a Claude Code session

Session-scoped scheduled tasks belong to one Claude Code session. Resuming brings back some of them, and the rest need a manual restart.

**1. Resume the session** with either command:

```text
claude --resume
claude --continue
```

Claude Code restores tasks scheduled with the `CronCreate` tool. Expired recurring tasks and one-shot tasks whose time has already passed are not restored. If you exited between turns by choosing `Exit and stop tasks`, the session-scoped tasks were lost at that point.

**2. List what came back.**

```text
what scheduled tasks do I have?
```

In the rows under Claude's `CronList` call, look for a value such as `next run 10:21 AM`. The same value appears under a `CronCreate` call when a task is created. Both need Claude Code v2.1.299 or later.

**3. Read the times with jitter in mind.** Jitter is the offset Claude Code adds so that many sessions don't reach the API simultaneously: a recurring task may begin late and a one-shot task early. A restored recurring task skips every run it missed while the session was down. Its next run is the first one due after you resume, and jitter applies to it. There is no catch-up within a live session either, where a task that came due during a long request fires just once when Claude is idle again.

**4. Restart lost loops.** Rerun your earlier `/loop` command for a self-paced loop (one whose interval Claude chooses) or any other loop that is missing, for example:

```text
/loop check the deploy
```

**5. Restart background processes.** Background Bash commands and monitors that were running when the session ended stay stopped after a resume. Ask Claude to start any that you still need.